**Q: At what point in CMEK setup do we change the retention setting? We're on Legacy ZDR in Claude Platform, and I can't tell if it comes before the key or after.**

The change happens in the attach step of the setup for customer-managed encryption keys (CMEK). For an organization on legacy zero data retention (Legacy ZDR), that step covers three actions: you switch the workspace to Standard data retention (30 days), you attach your key, and you accept the data retention terms. The switch is needed because CMEK and Legacy ZDR can't share a Claude Platform workspace. After the key is attached, you can't turn retention off for that workspace.